**Session types that allow the usage-limit pause**

The usage-limit pause in Claude Code holds a dynamic workflow's agents until a claude.ai limit resets, and it depends on the session. The session must be signed in with a claude.ai subscription without usage-based billing, and must be either an interactive terminal session or a local session you started in the Desktop Code tab. A run doesn't pause in non-interactive mode with `claude -p` or the Agent SDK, in a background session, or in a Remote Control or agent team teammate session. When the requirement isn't met, the affected agent fails.